Sana had allowed `Bash(rm *)` so that Claude could clear build leftovers without interrupting her. Now a command that pipes a file list into `xargs rm` brings up a permission prompt, and her scheduled `claude -p` job was refused on the same step.

Her rule is not mistyped. Claude Code 2.1.347 (December 14, 2026) made a breaking change: Bash allow rules, which pre-approve matching shell commands, no longer cover commands when `xargs` runs them. Rules such as `Bash(rm *)` and `Bash(sed *)` are affected. Those commands now ask, or are refused in `claude -p`.

At her desk, Sana answers the prompt. For the scheduled job, version 2.1.348 (December 15, 2026) helps: in `claude -p` and `dontAsk` mode, when a permission rule allows a program but not through `xargs`, Claude runs the program directly instead of giving up.